A computer science student, Amara, has just authorized her class project's Zoom App and now holds two working tokens. She is tempted to paste them into a config file and commit it so her teammates can run the app right away. The Zoom Apps SDK environment variables reference in the partner-built Zoom plugin, from Anthropic's knowledge-work-plugins repository, advises against this. It lists `ZOOM_ACCESS_TOKEN` and `ZOOM_REFRESH_TOKEN` under "Runtime-only values", apart from the standard `.env` keys such as `ZOOM_APP_CLIENT_ID`. The instruction for both reads: "Generate these during OAuth flow; do not hardcode them in repo files." They aren't fixed settings copied from Zoom Marketplace, since the OAuth authorization flow produces them while the app runs. Amara leaves both tokens out of the repository and has the app obtain them through the OAuth flow.